**Removing, renaming, copying and writing bytes from a mod**

Deleting, renaming or duplicating a file from a Claude Code mod (extension code in a plugin) is done with `$.fs.remove`, `$.fs.rename` and `$.fs.copy` respectively, while writing bytes goes through `$.fs.write`. These abilities arrived on November 30, 2026 in version 2.1.333, which also let mods pass `terminal` and `sandbox` options to `$.process`.